**I set up a second personal Claude account and want my old conversations in it. I've exported my data from the first one. Where's the import button?**

There isn't one. Data exported from Claude can't be imported into another personal Claude account, and Anthropic doesn't support migrating data between personal accounts. The export gives you a copy of your conversation data and account data to keep, but you can't load it into the new account.

Joining a Team or Enterprise organization is a different situation. In that case much of your work, though not all of it, can move directly into the organization's workspace with no export, provided the personal account and the organization use the same email address.